Every redeploy wipes the containers that host Tomasz's support-triage agent, and the conversations in progress disappear with them. His autoscaled workers also cannot pick up each other's work.

Both problems are standard reasons to give the Claude Agent SDK a `SessionStore`, an adapter that mirrors session transcripts to your own object store, key-value store, or database. There are three common motives. The first is multi-host deployment: serverless functions, autoscaled workers, and CI runners share no filesystem, and a shared store lets replicas resume one another's sessions. The second is durability, because local containers are ephemeral while an external store survives restarts and redeploys. The third is compliance and audit, since transcripts sit in storage you already govern, under your own retention rules, encryption, and access controls. Tomasz needs the first two. Resuming on another worker requires a working directory matching the original run's.